**Default properties of HubSpot deals and tickets**

Deals and tickets in the HubSpot CRM API each return eight properties when a request omits `properties=`. The hubspot-api skill reference in Anthropic's claude-tag-plugins repository lists them as below. Other properties must be requested by name, among them `hubspot_owner_id` on either type, `hs_is_closed_won` on a deal and `closed_date` on a ticket.

```
deals:   hs_object_id, createdate, hs_lastmodifieddate, dealname, amount,
         closedate, pipeline, dealstage
tickets: hs_object_id, createdate, hs_lastmodifieddate, subject, content,
         hs_pipeline, hs_pipeline_stage, hs_ticket_priority
```